A lawyer who needs to recall what an earlier review concluded, with each claim backed by a citation, doesn't have to build a tool from scratch in Claude Cowork. The job calls for a skill that knows the location of past decisions and the structure of the team's reviews. That skill is `/brief`, which ships ready-made with the Legal plugin and is modeled on the practice of a working legal team.